The STS issuer URL identifies an AWS account's token issuer in Workload Identity Federation (WIF) for the Claude API. Each AWS account has its own, in the form `https://<uuid>.tokens.sts.global.api.aws`. Once outbound web identity federation is enabled, the **IAM > Account settings** page displays it in the **Get Token Issuer URL** field. Python with `boto3` can also retrieve it:

```bash
python3 -c "import boto3; print(boto3.client('iam').get_outbound_web_identity_federation_info())"
```